# The two logs of self-hosted Claude Managed Agents

Access to self-hosted Claude Managed Agents is requested through your Anthropic account team. When a deployment misbehaves, begin by confirming that it runs the latest release. The exception is a deployment that is partway through an upgrade or a rollback, where that check doesn't come first.

Diagnosis relies on two logs that cover consecutive periods. The **migration log** records the database schema change that runs before the servers start. The **server log** records what happens after that.

## Docker Compose

One command prints both logs. Run it in the Compose directory, which is the one that holds `docker-compose.yml`:

```bash
docker compose logs migrate cma-server
```

## Kubernetes

The migration runs as a Job whose name is built from the name of the server's Deployment, so capture that name in a shell variable first:

```bash
server=$(kubectl -n cma-server get deployment -l anthropic.com/role=server -o jsonpath='{.items[*].metadata.name}')
echo "$server"
```

Empty output is a cue to check that `kubectl` points to the right cluster. Once the variable holds a name, stay in that terminal and run:

```bash
kubectl -n cma-server logs job/$server-migrate
kubectl -n cma-server logs -l anthropic.com/role=server --prefix --tail=20
```

The first line prints the migration log. The second prints the end of each server's log. Replace `--tail=20` with `--tail=-1` when you want the whole server log to search through.

Timing matters for the migration log on Kubernetes. It can disappear when the migration's Job stops retrying, so during an upgrade or rollback, read it while `helm upgrade` is still waiting. If an upgrade failed and the log is already gone, rerun `helm upgrade` and read the log during Helm's wait.